# The JSON Files of skill-creator: A Map

skill-creator is a plugin in Anthropic's GitHub repository anthropics/claude-plugins-official. It creates new skills, improves existing ones and measures how well a skill performs. The data formats it relies on are written down in a reference file, `skills/skill-creator/references/schemas.md`, which defines the JSON schemas for several files. Four of them are introduced here, each with its own role and its own fixed location.

**`evals.json`** defines the evals for a skill. It lives inside the skill directory at `evals/evals.json` and has two top-level fields: `skill_name`, which matches the name in the skill's frontmatter, and `evals`, an array of eval entries.

**`metrics.json`** is the output of the executor agent and is written to `<run-dir>/outputs/metrics.json`. Among other things it holds `tool_calls`, a count per tool type (the sample lists Read, Write, Bash, Edit, Glob and Grep), and `total_tool_calls`, the sum of all those calls.

**`grading.json`** is the output of the grader agent and sits at `<run-dir>/grading.json`. Its top-level fields are `expectations`, `summary`, `execution_metrics`, `timing`, `claims`, `user_notes_summary` and an optional `eval_feedback`.

**`history.json`** tracks a skill's version progression in Improve mode and is kept at the workspace root. It records `started_at` (an ISO timestamp of when improvement started), `skill_name` (the skill being improved), `current_best` (the version identifier of the best performer) and `iterations`.

| File | Location |
|---|---|
| `evals.json` | `evals/evals.json` in the skill directory |
| `metrics.json` | `<run-dir>/outputs/metrics.json` |
| `grading.json` | `<run-dir>/grading.json` |
| `history.json` | workspace root |

The two run files differ by one directory level: the executor's metrics go in the `outputs` subdirectory, while the grader's result sits directly in the run directory.